**Q: We page on-call whenever `session.status_terminated` comes in from Managed Agents, since terminated means it crashed. Why are we getting paged for sessions that went fine?**

Because "terminated" does not mean "crashed" here. In Claude Managed Agents, the `session.status_terminated` webhook fires when a session ends, whether on completion or on error. A successful session produces it just as a failed one does, so the event type alone can't justify a page.

Treat it as "this session is over." The payload is thin, holding only the event type and resource IDs, so use `data.session_id` to fetch the session's current state before deciding what to do. In the Python SDK, where `data` is `event.data` from `client.beta.webhooks.unwrap()`:

```python
if data.type == "session.status_terminated":
    session = client.beta.sessions.retrieve(data.session_id)
```